Stitching drone photos into a field map takes an agronomy assistant many minutes. In one long chat, the app discarded everything before an automatic summary, then delivered the finished map result and got a 400 error.

The stitching call is an async tool on the Claude Messages API, and the summary came in a `compaction` block from the `compact_20260112` edit. A call is still running at that block if its latest result before the block has `status: "running"`. That was true here, and without the earlier messages, a request carrying a later result of that call returns a 400 error.

So inspect each async call's latest result before the block. If one is running, keep the earlier messages, even after the call ends. The call then accepts later results as usual, whether or not the block has a summary.